An IT administrator named Hana keeps an inventory of every tool that her marketing agency's staff add to Claude. For each one she records what parts it contains and which outside address it reaches. An account manager has just asked for a plugin that links client records and social planning, so Hana needs both details.

The plugin is AI Social Hub by MakeBox, and its Claude marketplace listing names two components under "What's included".

The first is AI Social Hub, the connector, which connects to `social.makebox.ai`. Hana writes that address into her inventory. The second is `social-workflow`, which helps an authorized AI Social Hub & CRM user manage social content, customer conversations, bookings and sales where the connector exposes those tools. CRM stands for customer relationship management.

Hana also notes that users sign in to MakeBox and that MCP access is a separate subscription.